An oncologist is confident that the trial drug caused an abnormal lab value and wants to give it the strongest causal rating. She asks what that rating demands.

In the five-category example scale of the NIH/FDA protocol template in the clinical-trial-protocol skill, from Anthropic's anthropics/healthcare repository, the top rating is **Definitely Related**. It calls for clear evidence suggesting a causal relationship, with other possible contributing factors ruled out. The clinical event, which can be an abnormal laboratory test result, occurs in a plausible time relationship to administration and cannot be explained by concurrent disease or other drugs or chemicals. The response to withdrawing the intervention, called dechallenge, should be clinically plausible. The event must also be pharmacologically or phenomenologically definitive, with a satisfactory rechallenge procedure used if necessary. This is example text, which her own protocol may have customized.